**About to roll back: I froze the system prompt, yet the probe counts exactly as many dropped blocks. Useless fix?**

Hold the rollback. With preserved thinking on Claude API models such as Claude Fable 5.2, the dropped-block count cannot move while any edit remains on a conversation's first-break pair, the two requests where its reasoning was first invalidated. If another edit still sits on that pair, the replay probe shows the same breaks even after a correct fix.

Judge this change with the pair diff. Run `prefix_diff.py` on the pair and check whether the line you targeted, for instance `system[0] changed at char 78`, is gone. Save the end-to-end probe run for when every line on that pair has cleared.